**Q: How accurate does a Claude model need to be before I ship it? Is 90% the standard?**

The number depends on your task, and 90% is only what one Claude Academy example arrived at. Your accuracy floor, the share of test cases a model must get right before you'd ship it, comes from working out what one wrong answer costs you. The more it costs, the higher the floor should be. In that example, a mistake meant about 5 minutes of manual checking, and the team could absorb 5 checks per 50 reports, which gave 90%. If one wrong answer costs $1,000, perhaps because it reached a client, the floor goes to 100% and the model's price hardly matters.